Several on-call pages can trace back to one root cause, and a postmortem written in Anthropic's "Ship Your First Managed Agent" workshop has to show this. Such pages count as a single incident, with the others labelled as symptoms. The grouping appears in a table that lists page id, service and root cause, which the postmortem-report skill makes a required part of the PDF.